# Models, effort and consumption in Claude Enterprise

Two choices made inside a conversation shape what a Claude Enterprise organization spends. The first is the model, which has a direct and significant impact on spend. The second is the effort level, the amount of thinking Claude applies to a response. Token use rises with effort, so Max effort belongs with only the most demanding tasks, and routine work should run at a lower level.

The four models differ in token intensity and purpose.

| Model | Token intensity | Suited to |
|---|---|---|
| Claude Fable | Very High | The hardest, open-ended, highest-value work: deep research, complex analysis, long-running agentic work |
| Claude Opus | High | Complex reasoning, research, writing, analysis, coding, multi-step tasks |
| Claude Sonnet | Moderate | Lighter everyday tasks, writing, analysis, Q&A |
| Claude Haiku | Low | Simple lookups, summaries, fast responses, high-volume lightweight automation |

Claude Fable is Anthropic's most advanced generally available model. Claude Opus is a strong default for most roles. Claude Sonnet is fast and can serve as the default for groups whose work is simpler and high in volume.

Admins can back this guidance with a default, the model that new conversations start on, set at Organization settings > Models. "Anthropic recommended" updates by itself as new models ship. It currently means Sonnet in chat and the unified Claude experience, and Opus in Claude Code and Claude Cowork. "Choose your own" fixes one model as the organization's default until an admin changes it, which helps an organization standardize on a known model for predictable consumption.